# How to create and format a tabular-review spreadsheet in Google Sheets

These steps follow the Google Sheets output spec of the tabular-review skill, part of the corporate-legal plugin in Anthropic's claude-for-legal repository. They describe what the skill instructs Claude to do.

**1. Verify write access.** Claude checks first, never assumes unverified access, and falls back gracefully.

**2. Take the first available path.** The preferred one is a connected `gdrive` or `gsheets` MCP (Model Context Protocol) server with write/create capability. Second is the Google Sheets API via ADC (application default credentials). Last is a set of CSV files for manual import, with a `format-instructions.md` explaining how to apply color coding and data validation by hand.

**3. For the ADC path, confirm two prerequisites.** Python `google-api-python-client` must be available, and the user must have set up this login:

```
gcloud auth application-default login --enable-gdrive-access
```

The spreadsheet is then created with `sheets.spreadsheets().create()` and formatted with `batchUpdate`.

**4. Restrict sharing.** The grid is attorney work product, so it is created owner-only. Claude tells the user to share it deliberately and does not default to "anyone with the link."

**5. Color cells by state.** Inside `batchUpdate`, `repeatCell` with `userEnteredFormat.backgroundColor` sets the fill: default for `answered`, light yellow for `unclear` or `needs_review`, light gray for `not_present`. A hidden `_state` column for each data column can drive these colors through conditional formatting rules instead, which the spec calls cleaner than per-cell formatting and which survives sorting.

**6. Add verification columns.** A `Verified` column follows each group. It starts blank and gets a `✓ | ✗ | ?` dropdown through `setDataValidation`.

**7. Name the ranges.** A named range over each column keeps downstream formulas, such as pivot tables and conditional counts, readable.